Showing Claude a labeled picture first makes its answer about a second picture significantly more accurate. A single message can open with an example photo and the text "The image above has 11 marbles in it.", then continue with the target photo and the question "How many marbles are in this image?". In the Claude Academy course on Claude with Google Cloud's Vertex AI, Claude correctly replied "I count 12 marbles in this image". Pairing images and text this way is one-shot prompting.